`agent.message` and `agent.thinking` are the only values that the `event_deltas[]` query parameter accepts in Claude Managed Agents (beta). Each value names an event type to preview, and the parameter appears once per type:

```text
GET /v1/sessions/{session_id}/events/stream?event_deltas[]=agent.message&event_deltas[]=agent.thinking
```

The opt-in applies to the single stream connection that carries the parameter. A 400 error comes back when any other value is sent, and also when one request holds more than 100 values.